A home-brewing app calculates hop additions with Claude. Its author noticed that the request property for reasoning has one declared type while the object she wants to pass has another, and she began writing a small adapter method to bridge them.

The adapter can be deleted. In the Anthropic C# SDK, the `Thinking` property of `MessageCreateParams` takes a `ThinkingConfigParam?`, and that type converts implicitly from the concrete variant classes, such as `ThinkingConfigAdaptive`. The variant is assigned directly, with no wrapper around it:

```csharp
using Anthropic.Models.Messages;

var response = await client.Messages.Create(new MessageCreateParams
{
    Model = "claude-opus-5-6",
    MaxTokens = 16000,
    Thinking = new ThinkingConfigAdaptive { Display = Display.Summarized },
    Messages = [new UserMessageParam { Content = "Scale this hop schedule from 20 to 35 litres." }],
});
```

`ThinkingConfigAdaptive` selects adaptive thinking, the recommended mode for Claude 4.6+ models, where Claude decides when and how much to think.